# Ex Parte in the Claude Marketplace

Ex Parte is a plugin in the Claude marketplace intended for Ex Parte Enterprise users. Its marketplace listing gives it three purposes: researching U.S. patent litigation, exploring legal profiles, and reading existing reports and available source documents inside Claude. The listing also calls the plugin a connector, and it brings Ex Parte research into Claude through the user's Enterprise account.

The research side covers both matters and the people and organizations involved in them. A user can find U.S. patent-litigation cases, patents and reexaminations, and can inspect case dockets. The same user can explore parties, attorneys, law firms and judges.

Access has conditions. The connector is used with an Ex Parte Enterprise account, and that account must have MCP enabled. Record permissions apply, and so does document availability, which is why the listing speaks of "available source documents" rather than of every document in a case.

For analysis, the connector works with material that has already been written. Users can review existing analytical reports alongside the filings, and they can open original documents through Ex Parte links. The listing states the limit directly: "The connector reads existing reports; it does not generate new reports or automatically update court dockets." Inspecting a docket is therefore within the connector's scope, while keeping court dockets automatically updated is outside it.